**How Claude Meetings usage is reported**

Claude Meetings usage can land in several places in the beta organization Analytics API of the Claude platform. When Claude uses a member's connectors in a meeting, for example, that counts as the member's own usage. Work run for the organization, as opposed to a user account, has its own product value, although part of it is reported under `claude_code`, including work that predates the value's appearance in the organization's reports. That organization-level value, defined in `BetaAnalyticsUsageCostProductFilter`, is `claude_meetings`.